**Why `/sandbox` shows no Mode tab in Claude Code**

You type `/sandbox` expecting to pick a sandbox mode, but the panel has a single tab. That happens when a program required by the sandbox isn't installed, and the lone tab is Dependencies. A Linux example shows ripgrep as found, socat and the seccomp filter as installed, and bubblewrap as not installed with the hint `apt install bubblewrap`. The remedy is to install the marked programs and restart Claude Code. An Ubuntu AppArmor restriction reported there also has to be fixed.